Splitting an equipment manual into chunks for a Claude retrieval system raises the problem of keeping each chunk tied to the whole. Manually augmenting chunks with metadata is unnecessary with one family of models from the third-party provider Voyage AI by MongoDB, whose chunk-level vectors already capture full document context. Use `voyage-context-4`, or the previous-generation `voyage-context-3`, and replace `embed()` with the method these models require, `contextualized_embed()`.